**Q: Our form has several look-alike buttons, and Claude's computer use tool presses one that's nowhere near the right one. I've rechecked my coordinate scaling twice. What am I missing?**

Scaling probably isn't the culprit. A scaling error typically shows up as clicks shifted consistently in one direction. A click on an entirely different element usually means that the instruction was ambiguous, or that visually similar elements sit nearby.

Work on the prompt. Describe the target by appearance and position, for example "the blue Submit button in the bottom-right", so that only one element matches the wording. It also helps to split the interaction into smaller steps instead of asking for the whole sequence at once.